**Q: My director keeps asking what we're getting out of Claude Code, and I'd rather not build a spreadsheet by hand. Is there anything built in?**

Claude Code has a feature for this called contribution metrics, which is in beta. It puts your team's usage patterns and productivity gains in a single dashboard. Among the things it shows are pull requests (PRs) and committed code written with Claude Code's help. Contribution metrics come with Claude Code on the Claude Team plan, and the Enterprise plan includes all Team plan features.